Who approves a paused custom tool call, and who prints what the agent says, once the Go SDK executes tools automatically in Claude Managed Agents? The application does, in both cases. Its own stream loop still displays agent messages and still replies allow or deny to every call whose evaluated permission is `ask`, meaning the call is waiting for a decision. The loop leaves running the tool to the session tool runner from `client.Beta.Sessions.Events.NewToolRunner`, which handles neither confirmations nor messages and therefore runs next to the loop.

```go
go func() {
    defer stop()
    followSession(runCtx) // your loop: messages and ask decisions, no tool execution
}()
```